A software company's pricing page gets visitors all day. The web producer wants to try a substantial redesign with an AI agent, but customers should not stumble onto a half-finished layout while she experiments.

Webflow has a feature for this called a page branch, which is a private copy of a page. According to the Webflow listing on the Claude marketplace, when a user points an agent at a page branch, the live site stays untouched while work is under way. The producer therefore directs the agent, which is connected through Webflow MCP, to a branch of the pricing page and not to the live version. She describes her changes in plain language, and what the agent builds opens in Webflow's visual editor for her to review and adjust before publishing.